A veterinary clinic's scheduling software has a Node.js server with AWS credentials and a separate function that asks Claude to write appointment reminders. The developer has begun sketching her own code to turn AWS credentials into a temporary token for that function.

She can skip that work, because AWS publishes token-generator libraries for short-term API keys on Claude Platform on AWS. There are three, each in its own GitHub repository:

- JavaScript: `aws/token-generator-for-aws-external-anthropic-js`
- Python: `aws/token-generator-for-aws-external-anthropic-python`
- Java: `aws/token-generator-for-aws-external-anthropic-java`

Each one picks up AWS credentials through the standard provider chain and returns a time-limited token. The clinic's server runs the JavaScript library and hands the result to the reminder function, which sends it as `Authorization: Bearer <token>`. Installation steps and the full configuration options are in each repository's README. The token's lifetime defaults to 12 hours and cannot exceed that.